**Sorting refusals into "never" and "needs sign-off"**

A chip design firm is building a chart of the sites that Claude can't reach freely from Slack. The developer wants two columns, one for sites that are refused outright and one for sites that need someone's approval. After searching the returned JSON for a flag to sort on, she finds none.

The Claude Tag API (beta, Claude Enterprise organizations only) doesn't expose that difference. Each rule is a domain entry in a Bundle. An entry that requires approval appears with `action` set to `{"type": "block"}` and `read_only` set to `true`, since the API can't set an approval requirement. It also refuses requests as a block entry does. No field separates it from other read-only block entries. The chart can reliably split editable block entries from read-only ones, and it should note that the read-only group may include entries requiring approval.